**When old tool output crowds an agent's context window**

File reads and other tool calls can leave large results sitting in an agent's context long after they were useful. If those results can be fetched again, they can be removed from the current window, leaving behind only the record of the calls. The price is a repeat fetch whenever a removed result turns out to be needed. In the Claude API this remedy for tool-result bloat is tool-result clearing, set through a `context_management` edit whose type is `clear_tool_uses_20250919`.